To reach Claude from any spot in Slack, click the Claude icon in the AI assistant header; a panel appears along the window's right side. For a private exchange, send @Claude a direct message. To delegate a task and watch the work unfold in a thread, tag @Claude in a channel. These three entry points (the AI assistant panel, direct messages and channel tagging) are the surfaces of Claude Tag, the Slack integration that Team and Enterprise plans have in beta.